**Writing a runbook step called "confirm federation works" for our Kubernetes Claude API rollout. What should the on-call engineer look for? I assume the expiry comes back in milliseconds.**

The expiry is in seconds. With Workload Identity Federation (WIF), the pod's projected service account token is exchanged for an Anthropic access token, and a successful exchange response has two things to check:

- `access_token`, whose value starts with `sk-ant-oat01-`
- `expires_in`, the token's lifetime in seconds

If both are present, the exchange succeeded. For the failure branch of your runbook, note that a denied exchange can return an opaque `401` `authentication_error` with the message `Authentication failed`. The deny reason appears on the Claude Console's authentication history page.